**Q: I run the dev side of an online shop and saw something from Riskified in the Claude plugin marketplace. What does it actually do?**

That is Riskified Beacon Integration, a plugin listed in the Claude marketplace. It supplies Riskified developer tools for Claude Code. Its listing describes the plugin's job as automating the integration of Riskified's beacon fraud detection into merchant storefronts. For a team like yours, the relevant part is that it targets the work of getting the beacon integrated into a store, and it does that work from Claude Code. The description of what it automates comes from the plugin's own marketplace listing.